Raw Recording in the Zoom Windows Meeting SDK, which captures raw meeting data under local recording permission, has one mandatory condition and one flexible one. The meeting must have local recording enabled. In addition, the SDK user must satisfy any one of three options: being the meeting host or co-host, having received local recording permission from the host, or having joined with an OAuth app privilege token. The Zoom plugin's raw video capture guide states these requirements.